Traces from production can be turned into evaluation datasets, and those datasets, together with structured experiments, give a team a way to build prompts, models and configurations, validate them and benchmark them. Datadog says that working this way helps teams ship reliable AI agents faster. The capability belongs to Datadog Agent Observability, the company's AI observability product on the Claude Marketplace.